Retrieving session transcripts or chats from a Claude Enterprise organization is done through the Compliance API, which has to be on. One Enterprise Admin API key scope covers those records together with files, projects, artifacts, organization users, group members and, in beta, user preferences. That scope is `read:compliance_user_data`.